Suppose a test run is still in progress and Claude tells the user so, then calls no tool. The work isn't finished, because the application answered that call with a `"running"` result through the Messages API's async tools and still owes the final one. The application keeps going: it waits for the tests and delivers their outcome in a new `user` message. Both common exit checks break this flow, the test for `end_turn` and the condition `while stop_reason == "tool_use"`, so neither may end the loop while a call remains open.